When the user passes `--approve-harness` to `runner-scaffold.mjs`, the eval runner scaffold in the claude-api skill, it records a sha (a hash digest) over three things. The first is the runner file itself. The second is any lockfile that sits beside the runner or in the directory from which the runner is executed. The third is `_state.json.harness_paths`. This recorded sha is what the scaffold's harness-integrity gate relies on.